One old Linux server at a logistics company has a folder-setup script that its administrator, Dana, no longer trusts. The other servers are fine, so she wants to stop the script on that machine alone.

The script is the host's `WorktreeCreate` hook. Claude Desktop 18.57950.1 or later runs it by default when a user starts an SSH remote session on a Linux host with **Worktree** turned on. To turn it off for one host, Dana sets `disableAllHooks` to `true` in that host's Claude Code managed settings.

New managed settings can replace Claude Desktop's policy, including the sandbox, so she follows the procedure called "Add a key to Claude Code managed settings." The key has a wide effect: it also stops hooks that users set up on the host, the hooks in the host's managed settings, and the `WorktreeRemove` hook.